An infrastructure team uses a Claude Opus 4.8 agent for difficult command-line repair jobs. Most runs fail, and the team pays for several attempts before one works.

When an older Claude model mostly fails, the pass rate decides the saving from an upgrade. Failed attempts still bill their tokens, so each success carries the cost of the failures around it, and a model that succeeds more often has fewer to carry.

Anthropic saw this on Terminal-Bench 3, where an agent works alone on one written task and tests check the result. At `high` effort (the parameter governing thinking, tool calling, and self-verification), moving from Claude Opus 4.8 to Claude Opus 5 raised tasks solved from 15% to 41%. Cost per solved task fell from $63 USD to $28 USD, a 56% saving.

The team should replay its repair jobs on the newer model and compare total spend divided by jobs solved.